**Q: I have a long session in the Python Agent SDK and want to try a different approach from where it stands, without continuing the original. Do I have to start from scratch?**

No, you can fork it. In `ClaudeAgentOptions`, pass the existing session's ID as `resume` and set `fork_session=True`. The resumed conversation then moves to a new session ID instead of continuing the original session.

```python
from claude_agent_sdk import ClaudeAgentOptions

options = ClaudeAgentOptions(
    resume="<session-id>",
    fork_session=True,
)
```

Replace the placeholder with your real session ID. Because `fork_session` defaults to `False`, passing `resume` alone continues the original session.